**Q: Does every model in Claude Desktop on Claude for Government get the million-token window? And is there something I have to switch on?**

Only some models offer it. The context window is how much of a conversation Claude keeps in view at once, and on certain models it is about one million tokens (1M). When you start a new conversation or task on one of those models, it uses that window.

One exception involves older app versions. Before Claude Desktop 2.31226.0, a model of this kind has two entries in the model picker. On those versions, confirm that the entry labeled **1M context window** (in Code, **1M**) is the selected one when you begin new work.